Marcus watched a colleague's Claude Code session tick through a neat checklist of steps. In his own terminal he has given Claude a large, multi-step upgrade of a build system, yet no checklist ever shows up, however long Claude works.

What he saw was the Claude Code task list, the to-do checklist of items Claude creates to plan multi-step work. The list fills only in sessions that have the task-tracking tools. If his session doesn't have those tools by default, he can turn them on by starting Claude Code with an environment variable set:

```
CLAUDE_CODE_ENABLE_TODO_TOOLS=1 claude
```

Once the session has the tools, `Ctrl+T` shows or hides the list. The toggle still has no visible effect until Claude has created at least one checklist item, because there is nothing to display before then.